A machine shop quotes custom parts by running a toolpath calculation that lasts several minutes. Customers chatting with the C# quoting assistant see nothing during that time, and the Go version used on the shop floor stalls the same way, because Claude gets none of a turn's tool results until the slowest call returns.

Async tools on the Claude Messages API remove the stall. The application answers the calculation call right away with a running `tool_result`, declares the wait tool in `tools`, and sends a second `tool_result` for that call when the quote is ready.

C# and Go express the running status as a typed constant.

C#, on a `ToolResultBlockParam`:

```csharp
Status = ToolResultBlockParamStatus.Running
```

Go, on an `anthropic.ToolResultBlockParam`:

```go
Status: anthropic.ToolResultBlockParamStatusRunning
```

A block with a status can't also have `is_error`, so build it by hand if a helper would set that field.